One reply from Claude can ask an application for more than one operation: a weather lookup and a database query might both be requested at once. Code that reads only the first request would leave the other unanswered, so each requested tool has to be executed and each output wrapped in a `tool_result` block. On the Claude API, the requests arrive as `tool_use` blocks, and the marker that client-executed tools are waiting to run is the value `"tool_use"` in the response's `stop_reason` field.